A team planning to depend on one Claude model until at least December 21, 2027 can look to Claude Opus 5.6 or Claude Sonnet 5.6, neither of which will be withdrawn earlier on platforms Anthropic operates. The equivalent floor is November 9, 2027 for Claude Fable 5.2 and October 7, 2027 for Claude Haiku 5.5. Platforms run by partners decide their own timing. These "not sooner than" dates are Anthropic's retirement commitment.